**How many items does the sox-testing skill recommend sampling for a monthly control versus a daily one?**

A monthly control gets 2–4 samples and a daily control gets 20–40, with risk deciding where in the range you land. The sox-testing skill in Anthropic's Finance & Accounting plugin (anthropics/knowledge-work-plugins) ties recommended SOX sample sizes to how often a control operates:

| Frequency | Approx. population | Recommended sample |
|---|---|---|
| Annual | 1 | 1 (test the instance) |
| Quarterly | 4 | 2 |
| Monthly | 12 | 2–4, based on risk |
| Weekly | 52 | 5–15, based on risk |
| Daily | ~250 | 20–40, based on risk |
| Per-transaction | Varies | 25–60, based on risk and volume |

Per-transaction controls are the only ones for which volume is named alongside risk.